An online furniture retailer built a Claude Desktop add-on that looks up orders in an internal database. The support director wants agents to get that one and install nothing else, and so far her only method is a reminder in the team chat.

On a Claude Team or Enterprise plan, two controls for desktop extensions (local MCP servers packaged as `.mcpb` files) do this together. In **Organization settings > Connectors**, an Owner takes three steps:

1. Upload the company's extension.
2. Add it to the allowlist.
3. Turn on the allowlist.

Agents then install the order lookup from the directory in Claude Desktop. With the allowlist on, they can't install other extensions from the directory or any extension from an `.mcpb` file. The allowlist has limits: turning extensions off on a computer takes a device key set by an IT administrator.